An organization's policy can stop `/ship` and `/steward`, Claude Code's commands for opening and following up on pull requests, from starting. The sign is the message `Bundled skills are disabled by your organization's policy`. The person to ask is an Owner, who goes to the admin settings page at https://claude.ai/admin-settings/skills?tab=policy and turns on **Plugins and skills**.